An error message that says only "API error" leaves out which error the Claude API returned during streaming. In Python, the SDK's exception carries the status code, so the message can include it. The handler catches `anthropic.APIStatusError`, gives the exception a name such as `e`, and takes the value from its `status_code` attribute. Handlers for connection loss and rate limiting, when present, are placed ahead of this one.

```python
try:
    with client.messages.stream(
        model="claude-opus-5-6",
        max_tokens=64000,
        messages=[{"role": "user", "content": "Hello"}]
    ) as stream:
        final_message = stream.get_final_message()
except anthropic.APIStatusError as e:
    print(f"API error: {e.status_code}")
```